**Reporting a tool's outcome to Claude**

Once your application has run a function that Claude requested, Claude still has to be told how it went. In the Claude API, that report travels in a message with the `user` role, not an assistant message. Within the message's `content` list sits a block whose type is `tool_result`, known as the tool result block. The Python example below answers a request stored in `tool_use`.

```python
messages.append({
    "role": "user",
    "content": [{
        "type": "tool_result",
        "tool_use_id": tool_use.id,
        "content": "15:04:22",
        "is_error": False
    }]
})
```